**Q: Since the Accounting Email Listener in claude-agent-sdk-demos keeps rechecking Gmail, won't it label the same invoice over and over? Also, a JSON file appeared in my folder.**

That file is what prevents the repeats. The email-agent demo's Python listener creates `processed_emails.json` and records in it the IDs of emails it has already processed, which lets it avoid applying the 'finance' label to a message twice. When you suspect a tracking problem, meaning a question of which emails the listener counts as handled, `processed_emails.json` is the place to check.